**Incident review: the Monday digest that lost its report**

*Summary.* A weekly job asks `claude-opus-5-6` to summarize a sales report stored with the Claude Files API. On Monday the Messages API request failed, because the file that it referenced had expired.

*What happened.* The report was uploaded on Friday afternoon with the Python SDK (`anthropic` 0.124.0 or later, no beta header):

```python
uploaded = client.files.upload(
    file=Path("report.pdf"),
    expires_in_seconds=86400,
)
```

Passing a `pathlib.Path` was sound: the SDK reads any `PathLike` itself, and the form is async-safe with `AsyncAnthropic`. The fault was the lifetime. The value 86400 is one day, measured from the upload, so the file expired on Saturday. Monday's job still used its ID:

```python
response = client.messages.create(
    model="claude-opus-5-6",
    max_tokens=16000,
    messages=[{
        "role": "user",
        "content": [
            {"type": "text", "text": "Summarize the key findings in this report."},
            {"type": "document", "source": {"type": "file", "file_id": uploaded.id}}
        ]
    }],
)
for block in response.content:
    if block.type == "text":
        print(block.text)
```

The request was well formed, and the loop over `response.content` correctly selects text blocks. A message that references an expired file fails regardless.

*Repair.* The team uploaded the report again and ran the job with the new upload's `id`. Since `expires_in_seconds` can't be changed after upload, future Friday uploads pass 604800 (seven days) from the start.

*Open item.* One engineer had assumed that the short expiry also guaranteed removal of the file. Expiry is not a guaranteed-deletion control, and "File expiration" in the Files documentation should be read before it is relied on for data handling.